The `country` field of `external_user_details`, on a Claude API user profile (beta, created with `POST /v1/user_profiles`), is the country of the entity the profile represents. It is not the platform's country, and the platform is the one that determines it. The value is an ISO 3166-1 alpha-2 code in upper case, for example `US`. The API checks only its form, two uppercase ASCII letters, matching the pattern `^[A-Z]{2}$`.

```json
{ "external_user_details": { "country": "US" } }
```